**Q: On the Claude for Government tenant Readiness page, one step has a button and the rest sit under "Also review". Can I skip those?**

Not if people are unable to use Claude. Each checklist on the tenant admin portal's Readiness page singles out the earliest required step that isn't finished and explains why it is blocked. That step gives you either a button leading to the page where you make the fix, or a label naming who has to act, such as **Waiting on Anthropic**. The remaining unfinished steps are grouped under **Also review**, and every one comes with its own reason. When users can't use Claude, read through those as well as the first step.